**Tool changes between turns on Bedrock Mantle or Vertex**

Teams running Claude on Bedrock Mantle or Vertex can add and remove tools during a conversation by reference only, meaning by name. A single beta header is available on those two platforms: `mid-conversation-tool-changes-2026-07-01`. Supplying a tool by value, with its definition in the change itself, takes the other header for the mid-conversation tool changes beta, `inline-tools-2026-09-15`, which handles references as well. A request must carry one of the two headers to use the feature.